**Sandbox auto-allow in Claude Code**

Auto-allow is a mode of Bash sandboxing, the Claude Code feature in which the operating system limits where Claude's shell commands can write files and which network hosts they can reach. With auto-allow on, Claude Code approves most sandboxed Bash commands without showing a prompt. The approval covers most commands, not all of them. Claude Code can still ask about, or block, certain sandboxed commands, such as one that matches a Bash deny rule or an `rm` on a recognized critical path.